"Which of these credentials runs out first?" asks the on-call lead at a weather-data service, who is filling in a maintenance calendar for the agents that clean station readings on the company's Kubernetes cluster.

A self-hosted Claude Managed Agents deployment on Kubernetes has two items to put on that calendar. An environment key is valid for 365 days. The certificate of the dispatcher, the process that polls the server for work and gives each session its own sandbox pod, is valid for 825 days. Each one must be renewed before it expires.

For the key, the server also gives notice. During an environment key's last 30 days, it logs a warning on each request that uses the key, and the warning starts with this text:

```
environment key is within 30 days of expiry
```

The lead can search the server's logs for that text as a backstop to the calendar entry.